# Why the Claude Tag console rejects a pasted code

Three situations lead to the same rejection on the Claude Tag setup page: someone already redeemed the code, more than 15 minutes passed since Claude posted it in Slack, or the code originated in a different workspace. The first two follow from how pairing codes work, since they are single-use and short-lived. In any of these cases the console says the claim code is invalid, expired, or already used.